Two thresholds, 125% and 10%, help decide when an employee's hours deserve a question before payroll. The first is personal: overtime exceeding 125% of that worker's trailing 4-period average is flagged, as is any overtime from someone who usually has none. The second covers total hours that run more than 10% over a schedule, where one exists. A sample flag reads "Dee logged 14.5 OT hours. Her four-period average is 2." Both thresholds are set in the anomaly rules of payroll-prep, a skill in Anthropic's Small Business plugin.